**I saw something called SignWell in the Claude marketplace. What is it?**

SignWell is a plugin listed in the Claude marketplace on claude.com. Its listing describes it as a "Model Context Protocol server that orchestrates SignWell's e-signature workflows — create, send, track, and manage documents and templates." Model Context Protocol is usually shortened to MCP. Going by that description, the plugin covers four kinds of action (creating, sending, tracking and managing) on two kinds of object, namely documents and templates. The listing includes an "Add to Claude" link and names the tools that the server provides, such as `document_create`, `document_send_draft` and `template_list`.